New on the team at a bike-rental startup, an iOS engineer is told to let the app answer riders' questions with Claude and no embedded key. She wants to collect everything she needs before starting.

The method is App Attest, which authenticates iOS and macOS apps that call the Claude API from the device. Setting it up needs two things in hand: the Apple Developer Team ID, and the admin role in the Claude Console organization. If she lacks that role, registering the app in the Console falls to someone who has it.

The Xcode project needs a change too. She selects the app target and adds the **App Attest** capability under **Signing & Capabilities**. The app then uses App Attest through the Claude for Foundation Models Swift package, a beta that requires the OS 27 betas.